Before approving a jump host for Claude Desktop SSH sessions, an admin should ask whether users may also run Claude Code sessions directly on it. If the answer is no, the host should stay off the list. There is no way to mark a host as pass-through only, and every listed host is a possible session target. The list in question is the `sshHostAllowlist` key in Claude Code's managed settings.